Rafael maintains a small HTTP wrapper that signs requests with AWS credentials. He is adding a function that registers customers' KMS keys on Claude Platform on AWS and is listing the headers the wrapper should set besides the signature.

The endpoint is Create External Key, a POST to `/v1/organizations/external_keys` that creates a KMS key config for the caller's organization. Its example for Claude Platform on AWS sends these three headers:

```bash
-H 'Content-Type: application/json' \
-H 'anthropic-version: 2026-10-21' \
-H "anthropic-workspace-id: $ANTHROPIC_AWS_WORKSPACE_ID"
```

The `anthropic-workspace-id` header is the easy one to miss, because the examples for the Claude API and for Google Cloud (Anthropic managed) don't include it. Its value comes from the `ANTHROPIC_AWS_WORKSPACE_ID` environment variable. Rafael's wrapper sends these alongside the AWS SigV4 signing and the `x-amz-security-token: $AWS_SESSION_TOKEN` header, against `https://aws-external-anthropic.$AWS_REGION.api.aws`.